A publisher's overnight job asks Claude Opus 4.8 to produce full annotated editions of public-domain novels. Some editions run longer than the 128K tokens that one synchronous Messages API response allows, so the developer splits each book and glues the pieces back together.

Since nobody is waiting on a live reply, the Message Batches API fits. There, a beta header named `output-300k-2026-03-24` raises the maximum output to 300k tokens. The higher limit is a beta feature, applies on the Message Batches API, and requires that header.

The models that support it are Claude Opus 5.5, Claude Opus 5, Claude Sonnet 5.5, Claude Sonnet 5, Claude Haiku 5.5, Claude Opus 4.8, Claude Opus 4.7, Claude Opus 4.6, and Claude Sonnet 4.6. The developer can submit each book to `claude-opus-4-8` as a batch request with the header, and Batch API requests are also 50% off.